CLUE (Claude Looks Up Evidence), Anthropic's detection and response platform, was reactive at the time of Anthropic's article about it: an event fired and Claude investigated. Anthropic said the architecture supports something more ambitious, continuous exploration. In that proactive mode, Claude agents could hunt for suspicious patterns without waiting for detection rules to trigger. Examples include anomalies that match no rule the team has written and behaviors that look normal individually but unusual in aggregate.